Motion Creative Analytics, a Claude marketplace plugin that connects Claude to Meta ad data, analyzes creative performance across campaigns, according to its listing. The listing names three results of that analysis. The plugin surfaces the top performers, it spots creatives that are declining, and it helps users "understand what's working and why." These capabilities are claims made in the plugin's own marketplace description.